A ski resort's engineering team keeps a lookup table that maps each cloud to one model name for its lift-status chatbot. The row labeled "Bedrock" has been edited back and forth three times, because two developers each insist that their string for Claude Haiku 4.5 is the correct one.

Both are real, and the table needs two rows. Claude Haiku 4.5 has a pair of Amazon Bedrock model IDs:

| Where the request goes | Model ID |
| :-- | :-- |
| Amazon Bedrock | `anthropic.claude-haiku-4-5` |
| Amazon Bedrock, `bedrock-runtime` endpoint | `global.anthropic.claude-haiku-4-5-20251001-v1:0` |

The `bedrock-runtime` endpoint is the one that offers the InvokeModel and Converse APIs. Any of the resort's services that call either API should read the longer ID from the second row, while the short `anthropic.claude-haiku-4-5` stays under plain Amazon Bedrock.